# Design note: hooks and provisioning for a monorepo on Claude Code self-hosted runners

**Context.** Our team runs Claude Code on self-hosted runners against one repository that holds many services. This note records choices that depend on Claude Code 2.1.330 (November 20, 2026).

**Starting folder.** Most tasks concern a single service. The release gave the runner a `--start-dir` option, also settable as `SELF_HOSTED_RUNNER_START_DIR`, which has Claude begin in a chosen folder of the repository. We adopt it. Our settings and hooks need no edits, because they load the same way with or without the option.

**Hook concurrency.** Version 2.1.330 let `spawn-runner` hooks overlap, with up to `--hook-concurrency` of them per orchestrator and a default of 4. Our hook writes to one shared file and is not safe beside a second copy, so we set the value to 1 until it is rewritten.

**Failing fast.** Some checkout failures, such as a branch that doesn't exist, would repeat on any runner. The release made exit status 108 from a checkout hook end the session's start right away, with no attempt on other runners. Our checkout hook returns it for those cases only:

```bash
exit 108
```

**Prompt hook models.** The `model` field of a prompt hook gained support for aliases in this release, with `haiku` and `sonnet` as examples. We will write aliases there.

**Plugin provisioning.** We install plugins with `claude plugin install --json`. Two result fields were added in 2.1.330. We treat `commandFailed` as a failure, since it covers an install command that timed out, was killed or exited with an error. We log `commandPrinted`, which is true if that command wrote to stderr.